A sales account manager wants to read the full investigation behind a customer complaint and assumes the plant's quality dashboard will contain the documents.

It will not. The Quality Register in the Claude for Manufacturing plugin is internal, because it holds customer names and customer-notification deadlines. It carries each NCR (nonconformance report) and each 8D (structured problem-solving report) by reference only, which means the identifier and a one-line summary. The documents themselves are never placed on the page, and neither is any content from a redacted customer pack. The account manager can see that a case such as `NCR-2026-0141` exists, along with its status, owner and due date, but the write-up has to be read elsewhere. The plugin ties this handling to *The audience rule* in its shared file `secret-config.md`.